A robotics startup adds a second MCP server, for fleet telemetry, to its Claude Enterprise MCP tunnel. Its internal OAuth authorization server already has a tunnel route and published split metadata, and the first server signs users in without trouble. Sign-in to the telemetry connector fails.

One thing to check is a document on the new MCP server itself. When the authorization server has a route and split metadata, `authorization_servers` in this MCP server's `/.well-known/oauth-protected-resource` must list the hostname of the authorization server's route, or sign-in can fail.

The engineer opens that document on the telemetry server and sees only the authorization server's internal hostname. She edits it as step 4 of the "Publish split metadata" procedure shows. The check belongs before the connector is added: if the route's hostname is listed, the Owner continues with the standard connector steps.